Which of a solar installer's Claude API calls can be made cheaper by waiting? The developer first tried sorting them by prompt length, then by how important they felt, and neither gave a clear split. The app answers homeowners' questions in a quote chat, and it also writes a monthly energy-production summary for each customer.

One question sorts them: is anyone waiting on this response? When nobody is, send the request through the Batch API. When somebody is, keep it on the interactive path.

The monthly summaries have no one watching for them, so they belong in a batch. The Batch API charges 50% less for every token, and results arrive any time within 24 hours. The quote chat has a homeowner waiting for the reply, so it stays interactive. Before moving a job, check that it doesn't use fast mode, message threads, or Claude Managed Agents sessions, which batching does not combine with.